A corporate development lead, tired of dense spreadsheets, asks counsel to simplify the diligence grid. His proposal is to leave the cell empty wherever there is no clean answer on assignment, rather than using three different labels.

The tabular-review skill in the corporate-legal plugin of Anthropic's claude-for-legal repository keeps the labels apart on purpose. Its three "not found" states are `not_present` (the clause is not there), `unclear` (something is there but can't be confidently classified) and `needs_review` (a human must make the call), and the skill treats them as three different pieces of information. Its own illustration fits his case: a deal team handles "the contract is silent on assignment" very differently from "the assignment clause is ambiguous." Collapsing the states into one blank cell loses that distinction, so the skill has Claude record which one applies.